**Covering two sibling directories in a Claude Code sandbox rule**

Two directories such as `~/data/keys` and `~/data/tokens` have to be listed separately to be covered by a sandbox rule. Combining them as `~/data/{keys,tokens}` misses both, since that text points at one directory literally called `{keys,tokens}`. The reason is that braces, like parentheses, carry no special meaning in the path lists under Claude Code's `sandbox.filesystem` key. This example blocks sandboxed writes to both:

```json
{
  "sandbox": {
    "filesystem": {
      "denyWrite": ["~/data/keys", "~/data/tokens"]
    }
  }
}
```